**Spend limit endpoints (Claude API)**

Set Spend Limit, List Spend Limits, Get Spend Limit and Delete Spend Limit are beta Organization endpoints of the Claude API. The first two share the collection path: `POST` sets a limit and `GET` lists the organization's limits. The other two address a single limit through its `spend_limit_id`, using `GET` to retrieve it and `DELETE` to delete it.

```
POST   /v1/organizations/spend_limits
GET    /v1/organizations/spend_limits
GET    /v1/organizations/spend_limits/{spend_limit_id}
DELETE /v1/organizations/spend_limits/{spend_limit_id}
```